**Keeping a Claude Code desktop session out of your project folder**

By default, a session in the Claude Desktop Code tab has Claude working in the project folder you selected. If you want a session to get an isolated copy of the project instead, for example while running several sessions in parallel, and the project is a Git repository, you can give it a separate Git worktree. The control that does this is named **Worktree**, and you turn it on before the session starts.